**Reference by outcome: template toxicity rows in the clinical-trial-protocol skill**

The dose modification templates in Anthropic's clinical-trial-protocol skill (anthropics/healthcare repository) can be sorted by what happens to the study drug. ULN means upper limit of normal and CrCl means creatinine clearance. These selected rows are templates for preliminary protocols, not medical advice.

**Treatment continues**
- Grade 3 anemia (Hgb <8 g/dL) stays at the same dose, with transfusion as needed.
- Grade 2 creatinine elevation (1.5-3× baseline) stays at the same dose, with weekly monitoring.
- CrCl of 30-50 mL/min continues one level lower.

**A hold, with recovery time deciding the dose**
- Grade 3 thrombocytopenia (25-<50 × 10^9/L) waits for platelets ≥75 × 10^9/L and is reduced only after more than 7 days.
- Grade 3 ALT/AST elevation (>5-20× ULN) waits for ≤2.5× ULN or baseline and is reduced only after more than 14 days.

**A hold, then a lower dose**
- Grade 4 thrombocytopenia (<25 × 10^9/L) waits for platelets ≥75 × 10^9/L; cases with bleeding also wait for bleeding to resolve.
- Grade 4 anemia is transfused until Hgb ≥9 g/dL.
- Grade 4 ALT/AST elevation (>20× ULN) waits for ≤2.5× ULN or baseline.
- Grade 3 bilirubin (>3-10× ULN) waits for ≤1.5× ULN.
- Grade 3 creatinine (>3-6× baseline) waits for ≤1.5× baseline or CrCl ≥50 mL/min.
- Grade 2 pneumonitis gets prednisone 1 mg/kg/day tapered over 4-6 weeks and resumes after resolution to Grade ≤1 and a completed taper.

**Hold or discontinue**
- CrCl <30 mL/min allows either action.

**Discontinuation**
- Grade 4 bilirubin (>10× ULN) is permanently discontinued.
- So is drug-induced hepatitis (ALT/AST >3× ULN AND bilirubin >2× ULN).
- So is Grade 4 creatinine elevation (>6× baseline or dialysis).
- Pneumonitis ends treatment at Grade 3-4 or on Grade 2 recurrence.